A new Console Admin API key resolves the Compliance API's `api_key_not_restricted_to_organization` 400. The error affects a linked Claude Console organization with Enterprise Frontier Safeguards when the key was created there before the Compliance API turned on for that organization alone. Such a key can cover every organization under the parent. Create the new key in that same organization, where it is restricted to that organization, and resend the request.